**My test fixture for a missing scope uses `authentication_error`. Is that right?**

*I wrote the mock from memory and want it to resemble the real response.*

Change the type. The Claude Compliance API reports a missing scope with `error.type` set to `permission_error`. A realistic body looks like this:

```json
{
  "error": {
    "type": "permission_error",
    "message": "Missing required scopes. Got: ['read:compliance_activities'] Needed one of: ['read:compliance_user_data', 'read:org_audit']"
  }
}
```

The list after "Got" shows the scopes the key holds, and the list after "Needed one of" shows the scopes that would be accepted. Pair the fixture with a 403 status, which is what a missing scope returns. Have the test assert on status and type, since message wording might change over time.